Halfway through a refactor in GoLand, Jun realizes that he gave Claude Code the wrong instructions. He presses ESC to stop it, but the cursor jumps to the editor while Claude Code keeps working in the terminal.

The JetBrains terminal has its own option for moving focus to the editor with Escape, and turning it off lets ESC interrupt Claude Code operations. In a JetBrains IDE, the steps are:

1. Open **Settings → Tools → Terminal**.
2. Make one of two changes: uncheck "Move focus to the editor with Escape", or click "Configure terminal keybindings" and delete the "Switch focus to Editor" shortcut.
3. Apply the changes.

Either choice in step 2 is enough, so Jun simply clears the checkbox. The option is in the IDE's terminal settings, separate from the Claude Code plugin's own settings page.